**Confirming that Claude Code dropped an MCP tool for its name length**

To check whether an MCP tool was withheld from Claude because its full name exceeds 128 characters, launch Claude Code from your shell in debug mode:

```bash
claude --debug
```

Then open that session's log file, `~/.claude/debug/<session-id>.txt`. A dropped tool shows up with its full name and character count in the message `Tool "mcp__<server>__<tool>" is not sent to Claude: its name has <N> characters and the API accepts at most 128`.